**Does a 503 from the Claude Tag API mean my write was rolled back?**

Don't assume so. In this beta API, a `503` response doesn't say whether the change was stored. The clues depend on the request:

- **Set Up Slack Channel:** The `503` carries no error code, and the channel might already be set up.
- **Adding a credential or domain entry to a Claude Tag Bundle:** A resend that returns `credential_already_exists` or `domain_already_exists` shows that the first attempt was stored.
- **`DELETE`:** A `404` on the resend means the resource is already gone.

Credentials need one more check on that last point. Replacing a secret in claude.ai changes the credential's ID, so list the Bundle's credentials and look for the same name and hosts.